**Q: Odd pattern: whichever response I paste in as "A" seems to win more often. This is an LLM picking the better of two answers from my Claude API chatbot variants. Is that a known thing?**

Yes, it's called position bias: in a pairwise comparison, the slot a response sits in can sway the judge's verdict. There are two standard fixes. One is to randomise the A/B order for each case:

```python
import random

pair = [("old", old_answer), ("new", new_answer)]
random.shuffle(pair)  # keep the labels locally to map the verdict back
```

The other is to score both orders, once with each response in slot A, and average the two results.